**The `SpeakerView` example for the Zoom Video SDK**

`SpeakerView` is a sample class in the custom video guide of the partner-built Zoom plugin for Claude. It renders the active speaker large, at 1280x720 and high quality 4, and places everyone else in a thumbnail strip at 160x90 and lower quality 1. Its `setActiveSpeaker` method returns early, without re-rendering, when the requested user is already the active speaker.

```javascript
setActiveSpeaker(userId) {
  if (this.activeSpeaker === userId) return;

  this.activeSpeaker = userId;

  stream.renderVideo(
    this.mainVideo,
    userId,
    1280, 720, 0, 0, 4  // High quality
  );

  this.updateStrip();
}
```